**Questions about thinking blocks and Claude token counts**

*What is being counted?* The Claude API's token counting endpoint (`/v1/messages/count_tokens`) estimates the input tokens of a request before it is sent. A thinking block is the part of an assistant turn with `"type": "thinking"`, holding a `thinking` string and a `signature`.

*Does thinking from earlier assistant turns add to the total?* That depends on the model. Where a model keeps all prior turns, earlier thinking blocks count as input tokens. Where a model keeps only the last turn, the API strips them, and they add nothing.

*And thinking in the current assistant turn?* It counts toward input tokens.

*What does the call look like in the Python SDK?* Pass `thinking={"type": "adaptive"}` and include the earlier assistant turn, with its thinking block ahead of its text block:

```python
import anthropic

client = anthropic.Anthropic()

response = client.messages.count_tokens(
    model="claude-opus-5-6",
    thinking={"type": "adaptive"},
    messages=[
        {
            "role": "user",
            "content": "Are there an infinite number of prime numbers such that n mod 4 == 3?",
        },
        {
            "role": "assistant",
            "content": [
                {
                    "type": "thinking",
                    "thinking": "This is a nice number theory question. Let's think about it step by step...",
                    "signature": "EuYBCkQYAiJAgCs1le6/Pol5Z4/JMomVOouGrWdhYNsH3ukzUECbB6iWrSQtsQuRHJID6lWV...",
                },
                {
                    "type": "text",
                    "text": "Yes, there are infinitely many prime numbers p such that p mod 4 = 3...",
                },
            ],
        },
        {"role": "user", "content": "Can you write a formal proof?"},
    ],
)

print(response.json())
```

The response holds a single total, in the form `{ "input_tokens": 88 }`.

*Why count a conversation before sending the next turn?* The total shows whether the prompt fits the model's context window, and checking it first helps an application stay within the rate limits of its usage tier. The figure is an estimate, so the tokens actually used when the message is created might differ by a small amount.